Monday and Wednesday are the days a volunteer choir director holds online rehearsals, and her nephew is scripting the series for her. He assumes that Monday is day 1 and is about to enter the wrong numbers.

For a weekly recurring Zoom meeting, the days go in `recurrence.weekly_days`, a comma-separated string of day numbers. The count starts on Sunday: 1 is Sunday, 2 is Monday, and so on through the week. Monday and Wednesday are therefore `'2,4'`, which is the value used in the Meeting Automation guide of the Zoom plugin, a partner-built Claude plugin in Anthropic's knowledge-work-plugins repository:

```javascript
recurrence: {
  type: 2,  // Weekly
  repeat_interval: 1,
  weekly_days: '2,4',  // Monday, Wednesday (1=Sun, 2=Mon, etc.)
  end_date_time: '2024-12-31T00:00:00Z'
}
```

The object goes in the body of a `POST` to `https://api.zoom.us/v2/users/me/meetings` with `type: 8`. His guess of `'1,3'` would have booked Sunday and Tuesday.